Chat, file, and project content retrieved through the Compliance API lasts as long as your organization's claude.ai retention policy allows, unless a user deletes it sooner. Your organization controls that policy. If the policy is shorter than your eDiscovery horizon, export chat and file content before the retention window expires. Once retention has removed content, the Compliance API can't return it.